A solo consultant juggles three client repositories and wonders which of them justify extra setup before she gives Claude Code cloud tasks. One calls a client's API, one reads `DATABASE_URL` at startup, and one needs a tool installed before its tests run.

Cloud sessions run in a cloud environment, and the **Default** one has **Limited** network access, no environment variables, and no setup script. Configuring an environment is the right move in three cases: Claude has to reach domains outside the default allowlist, its sessions need environment variables set, or dependencies must be installed before Claude starts working. Her repositories line up with these. The first needs network access changed if the client's domain isn't on the allowlist, the second needs a variable, and the third needs a setup script unless the tool is pre-installed.